**Q: Our auth server is reached at one address, but its metadata gives a different issuer. Will Claude Desktop tolerate the mismatch?**

No. During OAuth sign-in to a managed MCP server, Claude Desktop reads the authorization server's `issuer` from one of these metadata paths:

```text
/.well-known/oauth-authorization-server
/.well-known/openid-configuration
```

The `issuer` has to match the authorization server's URL, and sign-in stops when it doesn't. Correct the metadata or the address so that the two agree.

While you're reviewing that metadata, check the scheme of the authorization endpoint too. Claude Desktop requires it to use `https`.